# Code review: a heartbeat script for Claude Platform on AWS

A teammate submitted this bash script, which calls the beta Record Heartbeat endpoint to maintain the lease on a work item in a Managed Agents self-hosted sandbox environment. The SDK and CLI environment worker already makes this call automatically, so the script is a learning exercise.

```bash
curl https://aws-external-anthropic.$AWS_REGION.api.aws/v1/environments/$ENVIRONMENT_ID/work/$WORK_ID/heartbeat \
    -X POST \
    -H 'anthropic-version: 2026-10-21' \
    -H "Authorization: Bearer $ANTHROPIC_API_KEY" \
    -d '{"desired_ttl_seconds": 90}'
```

**Authentication.** The host is right, but the bearer key belongs to the Claude API form of the request. Claude Platform on AWS uses SigV4 signing through `--aws-sigv4` and `--user`, plus the `x-amz-security-token` header.

**Headers.** Add `anthropic-workspace-id` and `anthropic-beta: managed-agents-2026-04-01`.

**TTL.** The optional `desired_ttl_seconds`, a time to live in seconds, is a query parameter and does not go in a JSON body. It states only the desired figure. Read `ttl_seconds` in the response for the effective TTL applied to the lease.

**Concurrency.** The script omits `expected_last_heartbeat`, the optional string query parameter that makes the update conditional (optimistic concurrency). With it, the server answers 412 Precondition Failed when the actual `last_heartbeat` differs. The comparison is skipped for work items that are `stopping` or `stopped`.

The revision below is a first heartbeat, which claims an unclaimed lease:

```bash
curl "https://aws-external-anthropic.$AWS_REGION.api.aws/v1/environments/$ENVIRONMENT_ID/work/$WORK_ID/heartbeat?desired_ttl_seconds=90&expected_last_heartbeat=NO_HEARTBEAT" \
    -X POST \
    -H 'anthropic-version: 2026-10-21' \
    -H 'anthropic-beta: managed-agents-2026-04-01' \
    --aws-sigv4 "aws:amz:$AWS_REGION:aws-external-anthropic" \
    --user "$AWS_ACCESS_KEY_ID:$AWS_SECRET_ACCESS_KEY" \
    -H "x-amz-security-token: $AWS_SESSION_TOKEN" \
    -H "anthropic-workspace-id: $ANTHROPIC_AWS_WORKSPACE_ID"
```

The value 90 is illustrative. On subsequent heartbeats, the server's previous `last_heartbeat` value, echoed exactly, takes the place of `NO_HEARTBEAT`.